An Owner on an Enterprise plan is following written instructions to get Claude answering in Slack. They tell him to use `Enable Claude Tag in Slack` at the top of the admin page. He sees no such label there, but he finds a switch with exactly that name on the Slack page and wonders whether it is the right one.

It isn't. When the Claude Tag docs mention `Enable Claude Tag in Slack` at the top of the Claude Tag admin page, they mean the switch labeled `Enable Claude Tag` in that position (`Enable Claude Tag for your organization` on the earlier admin page). The switch named `Enable Claude Tag in Slack` on the Slack page is a different control. He should go to Organization settings › Products, open the Claude Tag admin page, and check the top switch.